An engineer at a manufacturing firm wants Claude Desktop to work through SSH remote sessions on two aging machines that hold legacy code. Both accept the SSH connection, and both fail at install with different messages under **View details**.

The first shows `[CLI_NOT_RUNNABLE]`, on the card `Claude Code didn't run on <host>`. One cause of this error is a glibc (the GNU C library) older than 2.17. The engineer checks the version on the host:

```bash
ldd --version
```

An old glibc is only one cause, so a version of 2.17 or later means looking elsewhere.

The second machine's message starts with `Unsupported remote platform`. The fix there is to use a host with a supported operating system and processor.